Something on an organization's own infrastructure has to pick up incoming sessions and launch a Claude Code process for every one of them. In Claude Code self-hosted environments, which Anthropic announced in public beta on August 6, 2026, this work is done by a set of long-lived processes that the organization deploys, called runners.